Every time the session went quiet, a furniture retailer's script marked the review-analysis ticket as closed. Some tickets closed with no summary attached. Behind the script is a Claude Managed Agents (beta) agent that processes customer reviews through dynamic workflow runs.

The script ignored why the session went idle. When a run ends, the server gives the agent an ending notice, and the agent takes a turn on it. Three stop reasons on `session.status_idle` say nothing about whether that notice has been read: `requires_action`, `budget_reached` and `retries_exhausted`. None of them marks the work as done, even when no run is open.

The script should read `event.stop_reason.type`, close the ticket only at `end_turn` with no run open (not counting an idle that its own request, like an interrupt, caused), and handle the other three reasons separately.